**Scrolled up in Claude Code fullscreen. How do I tell that new output came in, and how do I get back to it?**

Watch the bottom edge of the transcript. In Claude Code's fullscreen rendering (a research preview), a `Jump to bottom` button floats there for as long as you're scrolled up. Once new output arrives, the button displays a count, for example `3 new messages`.

Scrolling up pauses auto-follow, the behavior that keeps the view on the latest output. Any of three actions resumes it: clicking the button, pressing `Ctrl+End`, or scrolling all the way to the bottom. Mac keyboards can't deliver `Ctrl+End` to Claude Code, so on macOS click or scroll unless you've rebound `scroll:bottom`.